**Q: After upgrading the Java SDK, my monitoring code can't find `last_error` on telemetry destinations where it used to be. Where did it go?**

It moved one level down. Anthropic Java SDK 3.23.0 (2026-12-16) added support for telemetry destinations outside beta and removed deprecated fields from the beta resource. Read `last_error`, `last_error_at` and `last_success_at` under `delivery_health.traces` instead of directly under `delivery_health`.

Two other changes came with it. The API's response to a delete has `telemetry_destination_id` instead of `id`. The beta telemetry destinations resource also stopped sending a beta value by default, and it now has the same fields as the generally available API, so beta callers need these updates as well.